**Does the SDK client inside the sandbox need an API key?**

No. In a per-session sandbox for self-hosted Claude Managed Agents (beta), authentication comes from the secret that Anthropic issued for the session, delivered in `ANTHROPIC_WORK_SECRET`, so the entrypoint's client carries no credential of its own. A Python entrypoint opens a bare client, passes it to `EnvironmentWorker` from `anthropic.lib.environments`, and starts the session without arguments:

```python
async with AsyncAnthropic() as client:
    worker = EnvironmentWorker(client, workdir="/workspace")
    task = asyncio.create_task(worker.handle_item())
    await task
```